**Q: I'm new to Claude Code and poking around the theme picker. Does it have any shortcuts of its own?**

It has two, both in the `ThemePicker` keybinding context, which is the set of bindings that applies in the theme picker dialog.

- Ctrl+T runs `theme:toggleSyntaxHighlighting`, which turns syntax highlighting on or off.
- Ctrl+E runs `theme:editCustom`, which edits the custom theme that is currently highlighted.

So to edit one of your custom themes, highlight it in the picker and press Ctrl+E. Those keys are defaults. To change either one, open `~/.claude/keybindings.json` with the `/keybindings` command and bind the action name to another keystroke in a block whose context is `ThemePicker`.